Your inference provider's answer is recorded in the server log when a risk detection check fails on a self-hosted Claude Managed Agents server. It's the `status` value on lines that contain `call failed`. Look it up when a second attempt fails, whether you started that attempt with **Run check** or waited for the next check. Also confirm that the provider's requirements are met and that the server's inference credential has access to `claude-haiku-5-5`. These steps address the page messages "Failed" and "Last check didn't finish".